VistaPrint has a plugin in the Claude marketplace, listed at claude.com/marketplace/plugins/vistaprint. The listing carries the tagline "Create custom printed products" and describes VistaPrint as a company that helps small businesses turn their ideas into printed goods. A user adds the VistaPrint plugin with the listing's "Add to Claude" button, which opens in a new tab.